A developer building a database migration assistant wants a stronger model to review the plan on one particular request, just before any schema changes run. Asking nicely in the prompt has worked only some of the time.

The advisor tool (beta) on the Messages API lets the working model, called the executor, consult a higher-intelligence advisor model mid-generation. To require that call on a request, set `tool_choice` to this value:

```json
{"type": "tool", "name": "advisor"}
```

The field is spelled `toolChoice` in the Java and PHP SDKs and `ToolChoice` in C# and Go. Two situations make the API return a `400 invalid_request_error`. One is an executor model that rejects forced tool use. The other is a request that uses manual extended thinking, `thinking: {type: "enabled"}`, rather than adaptive thinking. The developer should check both conditions before relying on a forced call for the migration step.